**Q: Do I always need the Preserved thinking page for a Claude API cost plan, or only sometimes?**

Only when the plan includes a lever that edits conversation history, `system` or `tools`. One such lever is enough to make Anthropic's Preserved thinking page required reading. Pruning old tool results on the client, rewriting the system prompt and changing tool definitions all qualify.

That page governs which history edits are valid. On models that run the preserved-thinking check, a client-side edit of earlier turns invalidates later thinking, and every edit also breaks the prompt cache from that point. The client-side prune recipes in Anthropic's cost guide and cost cookbook do not account for the check, so following one of those recipes does not replace reading the page.